**Which aggregator goes with the beta Messages client in C#?**

*We're moving a streaming call in the Claude API C# SDK from `client.Messages` to `client.Beta.Messages`. I figured our existing `MessageContentAggregator` carries over unchanged. Correct?*

That class needs to change. Streams from `client.Beta.Messages` use `BetaMessageContentAggregator`, while `MessageContentAggregator` is the one for `client.Messages`. An aggregator is the object that collects stream events as you read them, so that you can handle events and still obtain the final message built by the SDK.

- `client.Messages` pairs with `MessageContentAggregator`.
- `client.Beta.Messages` pairs with `BetaMessageContentAggregator`.

Update the aggregator type in the same edit that switches the call to the beta client, and keep collecting during your single read of the stream.